**The document content block with a base64 source**

A document content block is the structure that passes a base64-encoded PDF to Claude in a Claude API message. Its outer `type` is `"document"`, and its `source` object has three fields. The inner `type` is `"base64"`, `media_type` is `"application/pdf"`, and `data` holds the encoded file. In the Python below, `file_bytes` is the base64-encoded string of the PDF.

```python
{
    "type": "document",
    "source": {
        "type": "base64",
        "media_type": "application/pdf",
        "data": file_bytes,
    },
}
```